Claude Code Setup, the Anthropic plugin that recommends Claude Code automations for a codebase, lists MCP Servers and Skills among its five recommendation categories. MCP Servers means external integrations, and the plugin's README gives two examples: context7 for docs and Playwright for frontend. Skills means packaged expertise, illustrated by the Plan agent and frontend-design. Claude suggests the top 1-2 automations in each of these categories after scanning the code.